Get Tunnel and Archive Tunnel are endpoints of the Claude platform's Tunnels API that act on one tunnel, named in the path by the `{tunnel_id}` placeholder. Get Tunnel retrieves the tunnel with a GET request. Archive Tunnel archives it with a POST request to a path ending in `/archive`.

```
GET  /v1/tunnels/{tunnel_id}
POST /v1/tunnels/{tunnel_id}/archive
```

Both are in research preview, require `anthropic-beta: mcp-tunnels-2026-06-22`, and may change without a deprecation period.